**Q: Before I start linking projects for Enterprise Frontier Safeguards, are there Google Cloud security settings that could stop the setup partway?**

Two can: domain-restricted sharing and VPC Service Controls. Either one can block setup of Enterprise Frontier Safeguards (EFS, in beta, called Preview by Google Cloud) on Claude Models on Google Cloud (Google managed). If your platform uses one or both, talk to your Anthropic account team before you begin. Your Google Cloud account team can help as well.

For VPC Service Controls in particular, the perimeter must allow the EFS service accounts. Sorting this out early is worthwhile because you can't unlink a project yourself once it's linked in the Verification Portal.